Looking for a `model` key in the body of the Google managed Google Cloud example for Claude turns up nothing, unlike the Microsoft Foundry example, which puts `"model": "claude-opus-5-5"` in its JSON. With Google managed access, the model is selected by the path segment between `models/` and `:rawPredict`, as in `models/claude-opus-5-5:rawPredict`. A matching body looks like this:

```json
{
  "anthropic_version": "2026-10-21",
  "max_tokens": 1024,
  "messages": [{"content": "Hello, world", "role": "user"}]
}
```